When a Claude Code plugin command needs particular Model Context Protocol (MCP) tools allowed in advance, it lists their full names in its frontmatter, the header block at the top of the command's Markdown file. A command that creates Asana tasks needs only one name; a command using more tools adds them as comma-separated entries in the same array. The plugin-dev tool-usage reference puts this list in the `allowed-tools` field:

```markdown
---
description: Create a new Asana task
allowed-tools: [
  "mcp__plugin_asana_asana__asana_create_task"
]
---
```